**Q: I'm brand new to the FDE App plugin and haven't got much written down about our company yet, honestly just a rough description and one recorded call. Where would I begin, and is that enough to feed it?**

Begin with the component called "start". FDE App is a plugin in the Claude marketplace that describes itself as a Forward Deployed Engineer for a company, and its listing says that start does three things: it sets up the company, takes the first evidence, and shows a first useful result. The listing names four kinds of first evidence: a few sentences, a call transcript, SOPs (standard operating procedures), or an export. A short written description fits the first kind, and a transcript of the recorded call fits the second. Because the listing joins these options with "or", it presents them as alternatives for that first input.